**Omitting thinking blocks from a replayed turn**

Thinking blocks hold the reasoning Claude does under extended thinking, including before it calls a tool. Leaving them out of the assistant turn that you resend with tool results is permitted: the Claude API accepts the request. The consequence shows up in the work itself, because Claude Sonnet 5.5 carries on with the task lacking the reasoning it did ahead of the tool call. Keep the blocks in the replayed turn. In the Python SDK, resending the full content of the earlier `response` retains them:

```python
{"role": "assistant", "content": response.content}
```